**Four `terminal_reason` values for exhausted turns**

`api_error`, `malformed_tool_use_exhausted`, `budget_exhausted` and `structured_output_retry_exhausted` are `terminal_reason` values that version 0.3.204 of the Claude Agent SDK for TypeScript added. Before that version, turns that died on exhausted API retries or a malformed-tool-use give-up reported `completed`, and results for budget or structured-output exhaustion omitted `terminal_reason`. Commands consumed by any of these turns began reporting the `command_lifecycle` state `cancelled` instead of `completed`.